**Q: New hire here. A teammate said we have "several ways" to authenticate to Claude. What are they, and how do I pick?**

Each request to the Claude API carries a credential that tells the API who is calling, such as you or a service account in your organization. For accounts and organizations in the Claude Console (`platform.claude.com`), there are four methods, and the deciding factor is where the code runs:

- **CLI sign-in:** on your own computer, as you work.
- **Workload Identity Federation:** in CI, or on a server or cluster with an identity provider.
- **App Attest:** in an iOS or macOS app.
- **Developer API key:** on a server with no identity provider, or in a tool that asks for a key.

Code that reaches Claude through a cloud platform uses that platform's credentials instead.